**Q: Our MCP server works out its public URL from `X-Forwarded-*` headers, as it does behind our other reverse proxies. Behind the MCP tunnel, it gets the URL wrong. Why?**

The proxy for MCP tunnels in Claude Enterprise doesn't supply those headers. It strips `Cookie`, `Forwarded`, `X-Forwarded-*`, `X-Real-IP`, and similar headers from requests, and it adds no forwarding headers of its own. The `Host` header won't give the public name either, because it holds the host and port of the route's internal URL.

Set the tunnel hostname explicitly in the MCP server's configuration. That applies to any server that builds its public URL from `Host` or from forwarding headers.